**Hi, quick beginner question. If I send my own unsigned picture to the Files API for code execution, does Anthropic stamp its credential on it?**

No. Files you upload to the Claude API are stored as-is. A picture uploaded without Content Credentials (C2PA's signed manifest in a file's metadata) is stored without them, and one that already carries credentials keeps them. Signing applies in the other direction: to supported image, video, and audio files that Claude produces in the code execution sandbox and that you download through the Files API. For example, the stored `photo.jpg` you uploaded stays untouched, while a PNG chart that Claude generates in the sandbox is signed when you download it.